**Is there a real example of a Claude request running out of tokens?**

*I'd like to see an actual truncation before I write handling for it.*

The Claude Cookbook notebook "Sampling responses from Claude beyond the max tokens limit", published May 8, 2024, triggers one on purpose. Using the Anthropic Python SDK and the legacy model `claude-haiku-4-5`, it asks for more text than the limit allows:

```python
import anthropic

client = anthropic.Anthropic()
message = client.messages.create(
    model="claude-haiku-4-5",
    max_tokens=4096,
    messages=[
        {
            "role": "user",
            "content": """
Please write five stories. Each should be at least 1000 words. Number the words to make sure you don't lose track. Make each story about a different animal.
Put them in <story_1>, <story_2>, ... tags
""",
        },
    ],
)
print(message.stop_reason)
```

The printed stop reason was `max_tokens`, meaning the 4096-token limit ended the sampling, and the message broke off in the middle of the fifth story.